A freight-booking startup runs a quoting assistant on the Messages API. Its operations team already watches every other service in a monitoring backend that doesn't appear among Anthropic's named partners, and the lead developer assumes that she must buy a second tool just to see Claude requests.

That purchase may be unnecessary. OpenTelemetry traces from the Claude API and the Anthropic SDK can go to any platform that accepts the OpenTelemetry Protocol (OTLP). A trace is the full record of one request through a system. The listed partners, such as Datadog and Honeycomb, are examples, and other destinations are allowed.

She should confirm that the existing backend accepts OTLP. For SDK tracing, she then installs the SDK and registers a tracer provider. For API tracing, someone with the Admin permission adds a destination in the Claude Console or with the Admin API.